# Life Cycle of a Spend Limit Increase Request in the Claude API

The organization section of the Claude API reference includes a spend limit resource named Increase Requests, with list, get, approve and deny endpoints under `/v1/organizations/spend_limit_increase_requests`. The stages below follow one request, using the fields of the resource's `IncreaseRequestApproveResponse` object.

**1. Submission.** The `actor` field, of type `SpendLimitIncreaseRequestActor`, records who submitted the request. It is a `SpendLimitUserActor` or a `SpendLimitScopedAPIKeyActor`.

**2. Pending.** Of the three values that `SpendLimitIncreaseRequestStatus` allows, `"pending"` marks this stage. The `resolution` field is `null` for as long as the request is pending.

**3. Resolution.** When the organization's auto-approval setting approves the request automatically, the resolution is `auto_approval`. Any other ending is a `decision`, whether it came from an approve or deny call to the API, from an admin acting in claude.ai, or from an action by Anthropic.

**4. Outcome.** The remaining two status values, `"approved"` and `"denied"`, state the result. The `resolved_by` field, of type `SpendLimitIncreaseRequestResolvedBy`, records who approved or denied the request, and it offers the same two actor forms as `actor`. The `resolved_at` field is a date-time string.

Besides `resolution`, the fields `resolved_at`, `resolved_by`, `spend_limit` and `spend_summary` are all nullable in this object, so code that reads them has to allow for `null`.